The breakdown-diagnosis skill in Claude for Manufacturing tells Claude to verify that the sensor window, the period of logged sensor data pulled for a failure, actually covers the event. An export might stop an hour before the machine failed. In that case Claude must say so and must not reason from the adjacent data as if it were the event itself. The skill's reference describes this mistake as "the highest-risk error available here."